The `--bg and --print conflict` message requires Claude Code v2.1.198 or later. It appears when one `claude` invocation combines `--bg`, the background session flag, with `-p` or `--print`, the non-interactive flag:

```text
--bg and --print conflict: --print never starts the interactive session that `claude agents` attaches to, so the job would be unattachable. The prompt is the positional — drop --print: `claude --bg '<task>'`.
```

Before v2.1.198, the same combination printed no such message and silently created a background job that could never be attached to.